A developer building a meeting-notes summarizer tries Claude Fable 5.2 on the Claude API and gets `400 invalid_request_error` from even a one-line prompt. She rewrites the request several times with no change. Her organization, it turns out, is set up so that request data is not retained.

That setup is zero data retention (ZDR), and it explains the error. Claude Fable 5.2 (`claude-fable-5-2`) is a Covered Model, which requires 30-day data retention, so ZDR organizations receive this 400.

Dropping back a version does not help by itself. Claude Fable 5.1 is also a Covered Model with the 30-day requirement, and ZDR organizations get the same error there and on Claude Fable 5. For Claude Fable 5.1, ZDR is possible only if Anthropic expressly authorizes it. To call Claude Fable 5.2, she needs an organization with 30-day retention.